To build the `sub` of a grant from a self-hosted Claude Managed Agents deployment, take the deployment's issuer URL, change `https` to `wimse`, and append `/issuers/default/agent/` and then the agent ID. An agent for which the operator provides a tenant ID has that ID where `default` would be. In Keycloak, the result is the **User ID**, and the bare agent ID is the **Username**, when linking the agent's user to the provider under **Identity provider links**.